**Do I need a stream per subagent to catch approval requests?**

*In a Claude Managed Agents multiagent session every subagent has its own thread. I'm about to open a listener on each so I don't miss tool approvals. Is that necessary?*

For that purpose, watching the session stream is enough. A thread in Managed Agents (beta) is a context-isolated event stream for one agent, but when a subagent needs your client, the request is cross-posted to the primary thread. This covers a tool call paused for approval, either under the `always_ask` permission policy or under `auto` when no determination was reached, and a call that needs a custom tool result from your client. The cross-posted event carries `session_thread_id`, which tells you which thread the request originated in.